**Three Workspaces errors in the Claude API, compared**

The Workspaces endpoints of the Claude API, under `/v1/organizations/workspaces`, define several error codes. Three of them differ in HTTP status and in the state they describe.

| Error code | HTTP status | Meaning |
|---|---|---|
| `workspace_policy_violation` | 400 | The request breaks the organization's Workspace Policy. |
| `storage_attached_during_archive` | 409 | The Workspace was archived, but External Storage was attached to it during the archive and is still attached. |
| `workspace_created_incomplete` | 503 | The Workspace was created, but some of what the request asked for did not take effect, or may not have. |

For the 400 error, the message says which rule the request broke. Its details object, `WorkspacePolicyViolationErrorDetails`, carries a `field` of type `WorkspacePolicyField`, which names the request field that the broken rule applies to. The documented value is `"external_key_id"`, though other values may be returned. An organization admin can see the policy and change it in the Console.

The two other errors give opposite instructions about repeating a call. After the 409, the way to detach the storage is to archive the Workspace again, as a caller holding the `data-controls:external-storage:attach` permission. After the 503, the create request should not be sent again. The Workspace already exists, its ID appears as `workspace_id` in `WorkspaceCreatedIncompleteErrorDetails`, and the error's `message` says what to do with it.